**`401` responses when running @claude plugin scripts locally**

A `401` rejection is the expected result when a bundled @claude (Claude Tag) plugin script runs outside the credential-injecting runtime, such as during local development or in CI with no secrets configured. In those settings the token variable in the `Authorization: Bearer ${TOKEN}` header is either unset or a placeholder. Real credentials should be configured through the runtime's secret injection mechanism and never committed, according to the README of anthropics/claude-tag-plugins, the repository that bundles these scripts.